When a federation rule is aimed at a service account, meaning its target type is `service_account`, the tokens it mints act as that account. Two fields show which account that is: `service_account_id` carries the tagged ID, and `service_account_name` carries the display name at read time, a value that writes disregard. Both are nested under `service_account` within the rule's `target` attribute, which the Anthropic Terraform provider returns for items of its `anthropic_federation_rules` data source.